**We avoid extra credentials by using the machine's role. What could actually go wrong?**

*Self-hosted Claude Managed Agents on Docker Compose, files in a bucket. I've always treated a host role as the safer choice.*

For this setup, the threat comes from inside your sessions. Code that runs in a session could take the host's cloud role. If that role is what gives access to the Files API bucket, the code could reach every file, including files that have nothing to do with its session.

Pass the server its own credential for the bucket and don't use the host's cloud role. The warning applies to a bucket store on Docker Compose. On Kubernetes, you grant bucket access to the server's workload identity. The Files API is in preview on self-hosted Claude Managed Agents.